`redacted_at` and `redacted_by` are recorded on a memory version after it is redacted. Memory versions are the immutable per-change snapshots of Claude Managed Agents memory stores (public beta). The redaction clears four fields, namely `content`, `content_sha256`, `content_size_bytes` and `path`, and leaves everything else in place, including the actor and the timestamps, so the audit trail survives. In Python:

```python
client.beta.memory_stores.memory_versions.redact(version_id, memory_store_id=store.id)
```